**Bounding spend when the worker count is unknown**

You cannot tell in advance how many workers a Claude Managed Agents (beta) orchestrator will start, since it makes that decision from the question and the data it encounters. A bad question could send it spawning workers indefinitely. The protection is an enforced limit on the combined list cost of the orchestrator's thread and all worker threads; hitting the limit pauses the session. The Claude Cookbook orchestrator-pattern notebook picks $10, generous enough that a normal run never reaches it. This limit is the `budget` passed when the session is created.